When defense contractors and defense agencies handle non-controlled unclassified information, they can use Claude for that work, Anthropic said on April 2, 2025. The condition is that Claude runs on Google Cloud's Vertex AI in an environment authorized up to a particular Department of Defense level, which is Impact Level 2, abbreviated IL2.